**Q: How does Claude Code stop a plugin I installed from running the model's tool call before permission is granted? What does it track?**

That job belongs to sec-default, the built-in mod that guards an organization's settings (a mod is a plugin whose behaviour lives in a hooks module). It remembers each input the model sends, in any loop, for the newest 256 calls, starting the moment the input is whole. With that memory it keeps a person's mod from carrying out the call before it is allowed, on a best-effort basis. The engine informs its built-in copy of sec-default through a `tool.call` that runs nothing. That event is raised beneath `turn.step`, which puts it ahead of `session.append` and covers forks too, and also as a replayed call starts.